**Support bot marked a ticket "answered by backup" but the reply was a refusal**

*So, funny bug. With server-side fallback (beta) on the Claude API, we close a ticket whenever `usage.iterations` contains `fallback_message`. One customer got nothing useful. What did we misread?*

That entry only proves that a fallback model ran. It says nothing about whether the model agreed to answer. When every model declines, the iterations have the same shape as a successful fallback: a `message` entry for each model that declined, then `fallback_message`. The `content` array has one `fallback` block for each handover between models.

What gives the outcome away is `stop_reason`, which is `refusal` when all models declined. Test both in Python:

```python
iterations = resp["usage"].get("iterations") or []
ran = any(i["type"] == "fallback_message" for i in iterations)
all_declined = ran and resp["stop_reason"] == "refusal"
```